Claude for Google Workspace, Anthropic's beta add-on, lets users review Claude's edits before accepting them. The review looks different in each app: Google Docs shows suggested edits, Google Sheets shows highlighted cells, and Google Slides shows the new slides. Any change can be accepted or edited by the user.